**Q: I pay for Claude but can't remember which login I signed up with, and I want to cancel. Can support do anything if I can't get in?**

Yes. For paid subscribers who have trouble accessing their Claude account, Anthropic's support team can help locate login information, process subscription cancellations, and check refund eligibility.

To assist with any of these tasks, the team needs to validate details about your account and the payment method used, so have that information ready. To make the request, click the message icon in the lower right corner of the Claude Help Center, start a conversation, and select "I can't login."